Advancing one page does not imply the same movement in time on every Compliance API endpoint, because time direction comes from each endpoint's sort order. Activities are listed newest first, so advancing reaches older records; chats and chat messages are listed oldest first. All three resources share the mechanism that sets page direction: responses return `first_id` and `last_id`, and requests pass `before_id` or `after_id`. Anthropic calls this scheme cursor pagination.